**`allowedEgressHosts` and `allowedWorkspaceFolders` in Claude Desktop Code sessions**

`allowedEgressHosts` and `allowedWorkspaceFolders` are the two Claude Desktop settings behind the sandboxes that limit shell commands in Code sessions. Each setting produces its own sandbox: `allowedEgressHosts` yields the network sandbox, and `allowedWorkspaceFolders` yields the filesystem sandbox. The values that Claude Desktop supplies are not always final, because Claude Code managed settings can replace the sandbox along with other policy values.